**Outside code, outside content and infringing output**

A launch can bring in material that someone else owns, or produce material that infringes. Open-source dependencies are one route: certain copyleft licenses impose obligations that do not fit a proprietary product, so each specific license needs research. Stock images, fonts and datasets are a second. A third is functionality that emits content, including AI generation and publicly shown user uploads. A release that adds no dependencies, generates no content and accepts no uploads passes over this check. The Eight-Category Launch Review Framework in Anthropic's product-legal plugin names it the IP category.